A weather-alert startup keeps all its infrastructure with Google. It needs a fast model to label incoming storm reports from the public, and the developer assumed that using Claude would mean leaving Google's cloud for that one step.

Claude Haiku 5.5 is offered on Google Cloud, and in two forms: Claude Models on Google Cloud (Google managed) and Claude Models on Google Cloud (Anthropic managed). They are listed as separate platforms, so the team has to pick one, and the names differ only in the parenthetical that says who manages the offering. The model ID is `claude-haiku-5-5` on both, the same string that the Claude API uses, so the ID alone does not show which of the two is in use. Labeling reports suits the model, which is built for high-volume, latency-sensitive work such as classification and routing.